**Q: I'm new to MCP. Could someone walk me through the back-and-forth when a client fetches a long list from a server?**

Pagination in the Model Context Protocol (MCP) has one opening step followed by a loop:

1. The client sends a list request, for example `resources/list`, with no cursor.
2. The server returns a page of results plus `nextCursor`, an opaque string that marks a position in the result set.
3. The client sends another list request that carries that value as its cursor.

Steps 2 and 3 repeat. The server includes `nextCursor` if more results exist, and clients SHOULD treat a response without it as the end of results.